A security officer at a bank that already runs on AWS is asked to approve a vendor that will use an AI model during a system rebuild. Her first question is where the model runs. For LG CNS, the answer is Amazon Bedrock: the company reaches Claude through it, which lets the team run Claude inside the AWS security configurations its enterprise customers already have in place. LG CNS found that this changed adoption discussions with clients in regulated industries such as financial services. Hyosup Bae, Director and Head of Build Center at LG CNS, put it this way: "The conversation shifts from 'Can we trust this model?' to 'How can we use a technology that is already within our security boundary?'"